**Diagnosing a failed tool use from its span**

A raised error in a tool's code, or an error result from the tool, shows up as `tool_error` on Claude's OpenTelemetry tool spans. On spans that the Claude API emits, other values can replace it. A value like `max_uses_exceeded` is the `error_code` of a Messages API server tool's error result. On Managed Agents, `mcp_authentication_failed_error` means authentication to the MCP server failed, and `mcp_connection_failed_error` covers other connection failures. If the request itself failed while the tool was in use, the request's error type is recorded. The attribute that holds all these values is `error.type`.